**Where to put the "call this tool" instruction for Claude Fable 5.2**

Once a forced `tool_choice` is swapped for `{type: "auto"}`, Claude Fable 5.2 needs a written instruction naming the tool, and its location depends on how much rides on the call. The ordinary place is the `user` turn. If the application can't proceed without the call, the instruction moves to a separate message with `role: "system"`, which leaves earlier turns unchanged so their prompt cache hits and thinking blocks remain valid. This is a mid-conversation system message, and it is an option only on platforms that offer that feature.